A self-taught hobbyist notices that after weeks of watching Claude write his projects, he still struggles to write similar logic alone. He wonders whether anything is designed around doing the work instead of observing it.

Anthropic's learning-output-style plugin is built on that idea. Its README states the philosophy this way: "Learning by doing is more effective than passive observation." It says the plugin transforms the user's interaction with Claude from "watch and learn" to "build and understand," so that users develop practical skills through hands-on coding of meaningful logic.

In practice, the plugin's SessionStart hook instructs Claude in every session to find places where the user can write 5-10 lines of meaningful code, prepare the context and location, and explain the trade-offs. The README warns that this approach is interactive and that its additional instructions cost tokens.